**Q: New to the Claude Compliance API. In a remote session transcript, is there a timestamp for when a Slack message was actually posted?**

Yes, on entries whose `delivery` has `type` `poll_event`, which marks an event delivered to the session. The field is `delivery.sent_at`, an RFC 3339 time as the server recorded it. For a Slack message it is the moment the message was posted. For an event from a source the session subscribed to, it is the moment the event was delivered.

`sent_at` is null when the server recorded no time, so your code has to allow for that. It is separate from the entry's own `created_at`, which tells you when the message was recorded.